**Asking before chasing a second metric**

The person who set the goal of an eval hill-climb may regard the work as finished once that goal levels off, so the loop asks before pursuing anything else. With their approval, `/claude-api hillclimb` runs one more round on the Claude-powered app, aiming the analyzer at whichever untried guardrail metric or perf field has the most headroom. Gains already won must not regress in that round. Stopping is appropriate once no metric shows obvious room. Switching the goal in this way is retargeting.